# Scoping an automation project: what the Claude Tag API handles and what stays in claude.ai

Before building a job around Claude Tag Bundle credentials, the stored secrets through which Claude reaches outside services from Slack, separate the work that code can do from the work that it can't. The Claude Tag API is a beta available only to Claude Enterprise organizations.

**Within the API's reach**

- Adding credentials and rotating secrets from a pipeline or a secrets manager
- Auditing the credentials in a Bundle
- Stopping Claude from using a credential

**Outside it**

- Connecting a service that uses an OAuth sign-in or a client secret, which takes a connector added to the Bundle in claude.ai
- Updating or deleting any credential whose `read_only` is `true`, such as one of a type that the API can't add

The boundary can be found with a listing. It covers credentials that people added elsewhere, including in claude.ai, so the job may meet entries that it never created. This Python SDK loop labels each one:

```python
import anthropic

client = anthropic.Anthropic()

credentials = client.beta.organization.claude_tag.bundles.credentials.list(
    "capp_011CZkZjLP1cWxj5EtMmdgbq"
)

for credential in credentials:
    label = "read-only" if credential.read_only else "changeable"
    print(credential.id, credential.display_name, label)
```

Entries arrive newest first, and iteration pulls in additional pages automatically. When the `apc_` ID is already known, calling `retrieve` on the same resource with that ID and `bundle_id` returns the single credential. A port to another language changes the flag's spelling: Java and PHP use `readOnly`, while C# and Go use `ReadOnly`.